**Why lockout information comes before data freshness**

Step 7 of the daily-production-report skill in the Claude for Manufacturing plugin holds a safety rule that outranks all other ordering rules. Because of it, lockout information is placed above the freshness line on both the full Operations page and the short one. On the short page, readers see the machines to lock out, the diagnosis records that are safety-flagged or blocked for a missing flag, an explanation of why a seized machine may be missing, and the standing lockout line. The morning-plant-pulse skill titles this block Safety and never omits it.